Every night, a cron job in an expense-scanning app walks through uploaded receipt photos and removes those older than a week. The job fails now and then, and the developer is tired of maintaining it.

The Files API on Claude Platform can expire files automatically. She includes the `expires_in_seconds` form field in the upload request, `POST /v1/files`. Its value is an integer number of seconds from 3,600 (1 hour) to 7,776,000 (90 days), so one week is 604800.

The resulting `expires_at` timestamp, in RFC 3339 format, appears on every file response when the request omits the old `files-api-2025-04-14` beta header. For files uploaded without an expiration it is `null`. The lifetime has to be chosen up front, because expiration is set once at upload and cannot be changed later.